An administrator who wants to stop MCP servers that come from a user's own Claude Code files, or from the Claude Code files in a repository, has a managed setting for this in Claude Desktop. The release of 2026-12-22, v19.56994.1 (which also covered 19.56994.0), introduced it as `strictPluginOnlyCustomization`, a list of enum values that takes `"mcp"`. MDM deployments set it by that key name, while non-MDM and Bootstrap configurations use this JSON:

```json
{"workspace": {"strictPluginOnlyCustomization": ["mcp"]}}
```